`ZoomMtg.inMeetingServiceListener()` is the Zoom Meeting SDK method through which the Zoom plugin's Pattern 3 example (anthropics/knowledge-work-plugins) listens to seven events. They are `onUserJoin`, `onUserLeave`, `onActiveSpeaker`, `onMeetingStatus`, `onReceiveChatMsg` for chat messages, `onRecordingChange` for recording status, and `onUserUpdate` for audio/video state changes such as muted or video off. Each call takes the event name and a callback.

```javascript
ZoomMtg.inMeetingServiceListener('onUserUpdate', (data) => {
  console.log('🔄 User updated:', data);
  // Update UI: show muted/video off indicators
});
```